Priya maintains a provisioning script for a logistics startup. When a request to set up a new agent workspace fails, her log records only the HTTP status, and she cannot tell one failure from another.

The script calls the Claude API's Create Environment endpoint, `POST /v1/environments`, a beta endpoint that creates a cloud or self-hosted environment from a configuration. It can fail in two ways. Like any Claude API method, it can return the general HTTP errors. It also has codes of its own, which arrive in the response body as the value of `error.details.error_code`.

Priya changes the script to log that field next to the status. The endpoint-specific values are:

| `error.details.error_code` | HTTP status |
|---|---|
| `claude_code_key_creator_not_member` | 400 |
| `organization_on_hold` | 400 |
| `environment_create_disabled` | 403 |

She keeps a fallback branch for the general HTTP errors.